**Exercise with solution: does a different model or API change the status of an MCP tunnel?**

*Background.* MCP tunnels on Claude Platform connect a workspace to private Model Context Protocol (MCP) servers. An active tunnel can be used from the Messages API and from Claude Managed Agents.

*Problem.* An engineer calls an internal documentation server through a tunnel, using the Messages API with `claude-haiku-5-5`. The engineer wants an uptime commitment for the tunnel and proposes two changes. For each one, state whether tunnels remain supported and which status results.

1. Keep the Messages API and change the model to `claude-opus-5-6`.
2. Keep the model and move the work to a Managed Agents session.

*Solution to 1.* Tunnels remain supported, since the Messages API on the Claude API covers them for all models. The status stays at research preview. That label holds on every model, which means no model choice produces a more mature version of the feature.

*Solution to 2.* Tunnels remain supported here too. Managed Agents offers them for all models, also at research preview status. One listed requirement differs between the APIs: the required beta headers `mcp-client-2026-11-21`, `mcp-client-2026-09-15` and `mcp-client-2025-11-20`, any one of which suffices, are named for the Messages API and not for Managed Agents. In the Claude Console, the engineer would select the tunnel under **MCP servers** and fill in **Subdomain** and **Path**.

*Result.* Neither change delivers an uptime commitment. MCP tunnels are provided "as-is", they depend on Cloudflare, which makes no availability commitment for the underlying transport, and Anthropic may modify or discontinue them at any time.